Marcel, a solo consultant, has Claude work through his calendar and CRM in the browser every evening. He appreciates being asked before it opens an unfamiliar website, but approving the same two sites again and again has become tiresome.

Those prompts are how Claude in Chrome, the extension for all paid plan users, behaves: it asks for permission before visiting new sites. For websites that he trusts, Marcel can grant site-level permissions, which let Claude work without repeated approvals on those specific domains. He grants them for Google Calendar and Salesforce, the two sites in his call-logging routine. The permission covers only the domains he chose, so Claude still asks before going to a site that is new.